**I assumed Enterprise Frontier Safeguards only kicks in for models that need data retention, like Claude Opus 5.6. We also call models without that requirement from the same workspace. Those calls skip EFS, right?**

They don't. On Claude Platform, once Enterprise Frontier Safeguards (EFS, currently in beta) is in effect for a workspace, requests to models with no data retention requirement are covered along with the rest.

Claude Opus 5.6 does require 30-day data retention unless your organization qualifies to use it with Zero Data Retention (ZDR), and EFS is one ZDR route for eligible organizations. A model's retention requirement is not what decides whether EFS applies, though. The workspace decides that. To keep the calls to those other models off EFS, send them through a different workspace that isn't configured for it.